# Worked example: a refund tool that asks first

A support agent built on Claude Managed Agents needs to issue refunds through the developer's own code. The agent is created with `POST /v1/agents`, which is in beta and takes `managed-agents-2026-04-01` in the `anthropic-beta` header. Its `tools` array:

```json
[
  {
    "type": "custom",
    "name": "issue_refund",
    "description": "Refunds an order by its ID.",
    "input_schema": {
      "type": "object",
      "properties": {"order_id": {"type": "string"}},
      "required": ["order_id"]
    },
    "permission_policy": {"type": "always_ask"}
  },
  {
    "type": "agent_toolset_20260401",
    "configs": [
      {
        "name": "web_fetch",
        "url_sources": {
          "client_tool_results": {
            "type": "except",
            "tools": [{"type": "tool_reference", "name": "issue_refund"}]
          }
        }
      }
    ]
  }
]
```

The first entry has everything a custom tool requires: `type`, a unique `name` of 1 to 128 letters, digits, underscores or hyphens, a non-empty `description` that helps the agent decide when to call it, and an object-typed `input_schema`. Within the schema, `properties` and `required` are optional.

Without `permission_policy` the tool would get `always_allow`. The `always_ask` value demands confirmation first, and a third option, `auto`, lets the server allow, ask or refuse call by call.

When the agent calls the tool, the client receives an `agent.custom_tool_use` event whose `evaluated_permission` holds the server's decision, here ask. The client replies with `user.tool_confirmation` naming the event id. If it allowed the call, it performs the refund and sends `user.custom_tool_result` for that id. Under an allow decision the confirmation step would be absent.

The second entry stops `web_fetch` from fetching URLs found in refund results, while any other custom tool's results would still contribute URLs. An `except` list carries 1 to 128 distinct names. Emptying it causes a rejection, and `"all"` is the way to exclude nothing.